Data engineers have asked Noah, their cloud administrator, to let Claude Code sessions call cloud services with the identity already attached to a pod in the cluster. It looks like the quickest route.

The pod runs the self-hosted Agent Proxy (public beta), the proxy that those sessions go through. Sessions that use the pod's cloud identity get that identity's permissions. Before Noah allows this, he does two things: he applies the proxy's cloud identity limits, and he turns on best-effort blocks on dangerous cloud calls.

His review also extends past the pod. The limits for protecting the Agent Proxy VM and its disk still count when the proxy runs in Kubernetes. They apply to each cluster and each cloud account that hosts the proxy, a runner, or the orchestrator that starts runners, so Noah checks the accounts hosting his runners too.